An industry analyst preparing a briefing wants the top executive's own words on why a technology services firm would pair its know-how with an outside AI model.

For UST, a global digital transformation company, the statement appears in its case study on claude.com. Chief Executive Officer Krishna Sudheendra said: "Combining Claude with UST's engineering and industry expertise lets us bring industry-specific platforms to market that help clients operationalize AI-led decisions safely and securely."

In his account, Claude is combined with two kinds of UST expertise, engineering and industry knowledge. The result he describes is platforms specific to an industry, and their purpose is helping clients put AI-led decisions into operation safely and securely. The analyst should attribute this claim to Sudheendra. The case study also names three offerings by industry: UST CarePath for healthcare, UST IntelliOps for telecom, and UST FinX for banking.